**Q: I assumed Claude Code just invents the colors and fonts whenever it publishes an artifact page. Does it pay any attention to how my project already looks?**

It does, and it checks your project first. When Claude Code builds an artifact, a live web page published from your session to claude.ai, it looks for an existing design system in the project before choosing its own palette, typography, and layout. You can help that search along by writing your colors, fonts, and spacing values somewhere Claude can find them, such as the project's CLAUDE.md or a theme file in the repository.